Users who wanted to run Claude Code natively on Windows, or to provide a Bedrock API key, gained both options in a single release. Native Windows support came with a prerequisite: Git for Windows. The Bedrock API key goes in the environment variable `AWS_BEARER_TOKEN_BEDROCK`. Both additions appear in the Claude Code changelog under version 1.0.51.